**Skipping the client code for a studio booking bot**

A developer building a booking assistant for a recording studio already calls Claude through the Messages API. The studio's calendar tool is exposed as an MCP server, that is, a service speaking Model Context Protocol, the open protocol that standardizes how applications supply context to language models. He has started writing his own client to sit between the two.

The MCP connector removes that job. It lets Claude API users connect to MCP servers directly from the Messages API, with no MCP client to build. It supports features such as tool calling, which makes it a fit for integrating an MCP-compatible service like the calendar.

One condition belongs in his planning: the MCP connector is available in beta.